**I listed `pypi.org` and `files.pythonhosted.org` in `allowed_hosts`, so I shouldn't need the broader package manager flag. Why is environment creation still returning 400?**

Listing the registries yourself doesn't satisfy the check. In Claude Managed Agents (beta), the `packages` field installs packages into a cloud sandbox before the agent uses it. When an environment has `packages` and `limited` networking, `allow_package_managers` must be `true`. Otherwise the API rejects the request with a 400 error, even when `allowed_hosts` already names the registry hosts. The flag defaults to `false`, so omitting it triggers the same rejection. This Python SDK request sets it correctly:

```python
environment = client.beta.environments.create(
    name="data-analysis",
    config={
        "type": "cloud",
        "packages": {"pip": ["pandas", "numpy"]},
        "networking": {"type": "limited", "allow_package_managers": True},
    },
)
```